**Submitting a picture and prompt from Python**

Once a JPEG is encoded as a base64 string (`base64_string` below), it still has to reach the model. The Claude Cookbook's March 3, 2024 tutorial builds a message list, creates an `Anthropic()` client from the Anthropic Python SDK, and targets `claude-opus-5-5` with `max_tokens=2048`. The method that makes the Claude API request is `client.messages.create`.

```python
from anthropic import Anthropic

client = Anthropic()
message_list = [
    {
        "role": "user",
        "content": [
            {
                "type": "image",
                "source": {"type": "base64", "media_type": "image/jpeg", "data": base64_string},
            },
            {"type": "text", "text": "Write a sonnet based on this image."},
        ],
    }
]
response = client.messages.create(model="claude-opus-5-5", max_tokens=2048, messages=message_list)
```